A zoo's audio-guide team already calls Claude through Microsoft Foundry, sending the same animal fact sheets with each visitor question. The developer has heard that repeated text gets reused with no setup and wonders whether that holds for them.

The no-setup behavior describes Managed Agents, where prompt caching (reusing a stored prompt prefix) is always on, in Beta. For Microsoft Foundry, prompt caching is listed through the Messages API only, with Available status for all models. The same applies to Amazon Bedrock, Amazon Bedrock (bedrock-runtime), and Claude Models on Google Cloud (Google managed).

Messages API caching is opt-in, so the team's requests need `cache_control`. Since the fact sheets stay constant and visitor questions vary, the breakpoint belongs on the last block that is identical across requests. Caching through Managed Agents is listed for the Claude API, Claude Platform on AWS, and Claude Models on Google Cloud (Anthropic managed).